Every August, a systems administrator for a large district onboards dozens of new teachers. She doesn't want them inventing one more password for Claude, and she doesn't want to add each of them by hand from a spreadsheet.

Her district has a Claude for Teachers organization, the free Claude Enterprise organization for US K-12 schools and districts, so she can handle both in Organization settings. Admins there can require district SSO (single sign-on), which makes teachers sign in through the district's identity provider, and can provision members through SCIM, one of the two options for automatic account creation alongside just-in-time provisioning. She connects the identity provider, turns on Require SSO, and turns on SCIM provisioning. One side effect matters for her process: email invitations are disabled once automatic account creation is on. Teachers who join later sign in with SSO and land directly in the district's organization.